`meeting:read:invitation` is the Zoom granular OAuth scope for getting a meeting invitation, `meeting:write:invite_links` is the one for creating a meeting's invite links, and `meeting:update:registration_question` is the one for updating registration questions. The scopes reference in the Zoom plugin for Claude lists `:admin` and `:master` variants for these three. A fourth scope, `meeting:read:list_registration_questions`, covers listing registration questions, and its only listed variant is `meeting:read:list_registration_questions:admin`.